A little over half the cost bought a slightly higher pass rate for Claude Opus 5.5 on a SWE-bench Pro subset: about 97% solved at about $0.17 USD per task, against 95.3% at $0.29 USD with all tasks at `high` effort. The cheaper route began at `low` and sent its 13% of failures to `high`; beginning at `medium` cost about $0.24 USD for about 97%, failed attempts counted. The lift mostly reflects a second attempt, as repeating a `high` run's failures at `high` scores similarly but costs more. Re-running failures at higher effort is therefore chosen for its saving.